An IT administrator at a community college, Dennis, wants a scheduled script to call Zoom's API across the college's whole account overnight. Nobody will be awake to click anything, and the account belongs to the college itself.

Zoom Server-to-Server (S2S) OAuth fits his case. According to the OAuth flows guide in the Zoom plugin, a partner-built Claude plugin in anthropics/knowledge-work-plugins, S2S OAuth is for backend automation on your own Zoom account when no end-user interaction is needed and the work calls for account-wide API access. All three conditions describe Dennis's script.

Before writing it, he needs three credentials:

- Account ID
- Client ID
- Client Secret

No redirect URI is on that list, because the flow has no user approval step. The token request uses grant type `account_credentials`.